**Will Claude Code edit a file through a symlink? I keep some config files as links, and I'm curious whether a write can ever travel through one.**

It depends on where the link is and what does the writing. When the path Claude asks to change is itself a symlink, the Edit and Write tools refuse and point Claude to the link's target instead.

That refusal doesn't cover every case. A write can still go through a symlink in two situations: when one of the directories leading to the file is a symlink, or when a Bash or PowerShell command performs the write. For those writes, the outcome depends on where the resolved file sits relative to your working directories and Claude Code's protected paths.